Olu, a solutions architect, has to fill in an evaluation sheet before his client adopts a new add-on for its coding agent. The first column asks simply what the add-on can do. The add-on is the JFrog plugin for Claude Code, and its listing names four groups of key capabilities.

The first group is checks on artifacts: vulnerability scanning, provenance verification and curation checks. The second is governance of MCP tools and AI assets. The third is visibility into build and artifact metadata. The fourth is project administration, with tasks such as repository creation and permission management.

Olu can illustrate the rows with JFrog's sample prompts. "Show me curation audit events from the last 7 days" fits curation. "Which build produced artifact-name in repo-name?" fits metadata. "Provision a new project and create a local NPM repository for it." fits administration. Each prompt requires the plugin to be installed and authenticated.